# Code review: the handler of a unit conversion tool (Claude Agent SDK, TypeScript)

The submitted `convert_units` custom tool is meant to answer prompts as different as "Convert 100 kilometers to miles.", "What is 72°F in Celsius?" and "How many pounds is 5 kilograms?". Its schema and handler included these lines:

```typescript
unit_type: z.string(),
// ...
if (!fn) {
  return { content: [{ type: "text", text: "Unsupported conversion" }] };
}
```

**Comment 1: the category accepts any string.** A single tool is a sound design for these prompts, because Claude chooses the unit type and the units from the request. The conversion table has only three categories, though, so the schema should say so. Zod's `z.enum()` restricts a parameter to fixed values, and `.describe()` adds text that Claude sees:

```typescript
unit_type: z.enum(["length", "temperature", "weight"]).describe("Category of unit"),
```

Keep `z.string()` for `from_unit` and `to_unit`, and `z.number()` for `value`.

**Comment 2: the failure looks like a success.** `fn` is the conversion function looked up for the requested pair, and it is missing when the pair is unsupported. The draft returns its message as an ordinary result. Add `isError: true` and name the units, so that Claude can tell the user what went wrong instead of treating the failure as a normal result:

```typescript
if (!fn) {
  return {
    content: [
      { type: "text", text: `Unsupported conversion: ${args.from_unit} to ${args.to_unit}` }
    ],
    isError: true
  };
}
```

**Comment 3: the success path is approved.** A successful handler returns a `content` array of blocks, and this one does:

```typescript
const result = fn(args.value);
return {
  content: [
    { type: "text", text: `${args.value} ${args.from_unit} = ${result.toFixed(4)} ${args.to_unit}` }
  ]
};
```